Two identifiers, one from each company's side, complete the AWS KMS key policy for Claude customer-managed encryption keys (CMEK). Anthropic's side supplies the organization ID, a UUID entered with no `org_` prefix. Claude Console users find it at platform.claude.com/settings/organization, and claude.ai users open **Organization settings** and then the **Organization and access** page. AWS supplies the customer's account ID. In the `key-policy.json` template, the organization ID replaces `<ORGANIZATION_UUID>` and the account ID replaces `<AWS_ACCOUNT_ID>`.